**Claude Code cloud sessions run in the cloud, so I figured they'd be in the Compliance API's remote session list. They aren't. Bug?**

This is intended behavior. Claude Code cloud sessions, including Claude Code cloud scheduled tasks, run on cloud infrastructure instead of the user's machine, yet the Compliance API does not count them as remote sessions and the session endpoints do not return them. The exception is a cloud session that belongs to a project in the new projects experience, whose coverage is in beta.

Running in the cloud is not enough to qualify. The remote session endpoints (`/v1/compliance/apps/sessions/remote`, Claude Enterprise only) return sessions from just four sources: Cowork, Claude Tag, Claude Duet, and the new projects experience.